An engineer at a freight logistics company is letting Claude reach an internal shipment-tracking tool. While reading the deployment's configuration, she finds the word `gateway` everywhere. She starts hunting for separate client pods and proxy pods, and she can't work out which one `gateway` means.

She is deploying an MCP tunnel in Claude Enterprise with the Helm chart, and the chart's naming explains the confusion. The two components don't get separate pods. Every pod runs both the tunnel client and the proxy (`mcp-proxy`). The chart applies the name `gateway` to two things: the pods themselves and the proxy inside them.

Both meanings appear in `values.yaml`. Her routes to MCP servers sit under `gateway.config.routes`, and `gateway.replicaCount`, which is 2 by default, determines how many tunnel clients this install runs.